**Does compaction work inside message threads?**

Only in a limited way. Message threads are a beta Claude Platform feature that avoids resending the conversation while the thread lasts, and they come with restrictions on context management. Compaction on demand, where you choose the moment to compact a long conversation, is unsupported. Most context editing is unsupported as well.

The exception is threshold compaction, which is triggered at a token count. Threads accept one form of it on three platforms: the Claude API, Claude Platform on AWS, and Claude in Microsoft Foundry. If your agent depends on compacting on demand or on context editing, weigh those limits before adopting threads.